The Zoom plugin's Meeting SDK Web Client View runbook, kept in Anthropic's knowledge-work-plugins repository, has a rule about what it calls wrapper platforms, which it lists as Web, React Native and Electron. It says these platforms require extra runtime and bridge checks. The note appears in the runbook's first preflight step, where the developer confirms the integration surface before deep debugging.